Replays against `/v1/messages` are billed, and one with no reasoning in it reveals nothing about preserved thinking, the Claude API check on thinking blocks that are sent back. The first step is therefore to learn how many `thinking` blocks the recorded assistant turns contain. The replay script reports the number it would send back, without making any request, when `drop_block_probe.py` is given `--dry-run`:

```text
python3 shared/preserved-thinking-migration/drop_block_probe.py captures/ --dry-run
```